**Q: What should go in `tsconfig.json` so I can type-check my Claude Code mod? I haven't made one yet and don't want to guess the compiler options.**

You can skip writing it. When Claude Code (v2.1.287 or later) loads a mod from `--plugin-dir` in an interactive session, or loads one that Claude wrote for you, it generates a `tsconfig.json` in the mod's `.claude-plugin/types/` directory. Its compiler options fit a hooks module, the mod's entry file. If your mod has no `tsconfig.json` of its own, Claude Code also adds one at the mod's root that extends the generated file. After that, your editor type-checks the mod with no further setup, and so does this command:

```bash
tsc -p ./first-mod
```

The root file is added only when the mod lacks its own `tsconfig.json`.